A technical writer named Annelise keeps her manuals in a git repository that is configured to convert certain files to text before comparing them. She notices that the changes Claude Code shows her don't look like the converted output she sees from git on the command line.

This follows from Claude Code 2.1.222. That release changed three views to use raw git blob content, the file contents as git stores them: the `/diff` view, the Remote Control workspace diff, and file-edit diffs in Claude Code on the web sessions. These views ignore diff drivers configured in the workspace, and they ignore textconv, git's conversion of files to text for diffs. Annelise's repository configuration therefore has no effect on what `/diff` displays in Claude Code.